A sales-analytics tool lets Claude run code to crunch uploaded spreadsheets. Its developer builds a monitoring panel from the organization's token report and cannot find any trace of those code runs.

The panel reads the wrong endpoint. In the legacy Usage and Cost API for Claude Console organizations, the usage endpoint (`/v1/organizations/usage_report/messages`) does not include code execution. Those costs show up in the cost endpoint, `/v1/organizations/cost_report`, under `Code Execution Usage` in the description field. Group by description to see them:

```bash
curl "https://api.anthropic.com/v1/organizations/cost_report?\
starting_at=2025-01-01T00:00:00Z&\
ending_at=2025-01-31T00:00:00Z&\
group_by[]=description" \
  -H "anthropic-version: 2026-10-21" \
  -H "x-api-key: $ANTHROPIC_ADMIN_KEY"
```

The panel can then pick out the entries described as `Code Execution Usage`. Their amounts are daily and in USD, written as decimal strings in cents.